**`distinct_conversation_count` is missing from `/v1/organizations/analytics/projects`. Where did it go?**

That Claude Enterprise Analytics API endpoint reports the new projects experience, and it uses `distinct_session_count` in place of `distinct_conversation_count`. The ID format differs from the classic project usage endpoint (`/v1/organizations/analytics/apps/chat/projects`) as well:

| | Classic projects | New projects experience |
| --- | --- | --- |
| `project_id` prefix | `claude_proj_` | `chan_` |
| Count field | `distinct_conversation_count` | `distinct_session_count` |

Your request code can mostly carry over, because both endpoints take the same query parameters. The exception is the value of the `project_id` filter: on `/v1/organizations/analytics/projects` it takes `chan_` IDs only, so don't pass `claude_proj_` IDs there.